**Q: After I remove a customer-held bucket from a user profile with the data controls API, what should I tell the customer about deleting it?**

Tell them to keep it working in Google Cloud. With Enterprise Frontier Safeguards (EFS, in beta) on Claude Models on Google Cloud (Google managed), taking a bucket off the profile doesn't end Anthropic's need for it, because the data already stored still depends on it.

The obligation covers encryption keys as well as buckets, and it follows all three kinds of change made through the data controls API (beta): replacing, removing, and turning off. It falls on whoever holds the key or bucket, which in your case is the end customer.